Memory stores in Claude Managed Agents attach when a session is created, not afterwards, according to the notes for the "Ship Your First Managed Agent" workshop. The same notes describe session outputs: files that the agent writes under `/mnt/session/outputs/` become visible a few seconds after the turn ends, through this call:

```python
files.list(scope_id=session_id)
```